Teams that build their own images so a Claude Enterprise MCP tunnel works with a TLS-intercepting forward proxy should collect several things beforehand. On the decision side, pick a certificate option. From the network team, get the root certificate authority (CA) certificate of the forward proxy. For tooling, have a container registry available, have Docker, and have cosign at version 3 or newer.